The `journal-entry-prep` skill in Anthropic's Finance & Accounting plugin lists 12 common errors to check for in journal entries. In order, they are unbalanced entries, wrong period, wrong sign, duplicate entries, wrong account, missing reversal, stale accruals, round-number estimates, incorrect FX (foreign exchange) rates, missing intercompany elimination, capitalization errors and cut-off errors. The skill does not provide financial advice, and it says qualified financial professionals should review all entries before posting.